**`--ax-screen-reader` in Claude Code**

The `--ax-screen-reader` flag makes Claude Code render screen-reader friendly output: flat text with no decorative borders or animations. It takes precedence over both `CLAUDE_AX_SCREEN_READER` and the `axScreenReader` setting.

```bash
claude --ax-screen-reader
```

Because the flag forces the classic renderer, the `tui` setting has no effect while it is used. Attached background sessions are an exception and still render fullscreen. The flag requires Claude Code v2.1.181 or later.